**Worked example: reading machine rows in a claude-for-manufacturing floor layout**

Anthropic's claude-for-manufacturing plugin stores a site's machines in a single pipe table inside the floor layout, one row per labelled shape on the floor plan drawing. All eight columns are required. Two rows from the contract's Fairview example follow:

```
| Label | Asset | Asset name | Box | Zone | Read | Status | Confirmed at |
|---|---|---|---|---|---|---|---|
| Puma 3 | DOOSAN-PUMA-03 | Doosan Puma 3 | 0.07,0.64,0.16,0.22 | Cell C | clear | confirmed | 2026-11-10 |
| Bar saw | - | - | 0.77,0.64,0.16,0.22 | Cell D | clear | unmapped | - |
```

**Puma 3.** `Label` is copied verbatim from the drawing; had the read mark been `unsure`, a `?` would be appended. `Asset` is the key `DOOSAN-PUMA-03`, verbatim from the data, and `Asset name` gives the data's own spelling, so both spellings remain visible. `Box` is `x,y,w,h`, normalized 0 to 1 with the origin at top left. `Zone` has to be one named in the layout's `Zones` line. Because `Status` is `confirmed`, this row draws figures, and `Confirmed at` shows the day of the person's yes.

**Bar saw.** This shape is on the drawing and in no data, so `Asset` is `-` and `Status` is `unmapped`. It is drawn as a neutral outline and listed under *On the plan, not in the data*. The third status, `proposed`, draws no figures either, and a label read as `unsure` never reaches `confirmed`.

**Things with no row.** `HAAS-UMC-01` exists in the data but has no row, so every report shows it, with its figures, under *Not on the floor plan*. Unlabeled shapes that the person said are not machines are left out of the table.